**A teammate insists Claude Haiku 4.5 discards its reasoning after every single API request, even halfway through a chain of tool calls. True?**

Not true. What matters is the kind of user message you send, not how many requests you've made. Claude Haiku 4.5 by default keeps thinking blocks for the turn in progress, and one turn can span several requests. A user message carrying a `tool_result` doesn't trigger stripping, so thinking blocks you send back during the loop stay in the context window and are billed as input.

Stripping happens when a user message arrives that isn't a tool result, such as a new plain-text question. All earlier thinking blocks are then removed, and the prompt cache misses from the first of them. Claude Sonnet 4.5, Claude Opus 4.1, Claude Opus 4, and Claude Sonnet 4 share this trigger on platforms that still serve them.